**Branching on who sent a message in Go, from SDK v1 to v2 (Claude API)**

Filtering a conversation for user turns now means testing a pointer, as the role constants of `MessageParamRole` and `BetaMessageParamRole` no longer exist in Go SDK v2:

```go
// Before
if message.Role == anthropic.MessageParamRoleUser {
	blocks = message.Content
}

// After
if message.OfUser != nil {
	blocks = message.OfUser.Content
}
```

Assistant and system turns are found the same way through `OfAssistant` (`*AssistantMessageParam`) and `OfSystem` (`*SystemMessageParam`). Logging code that just wants the role's name can call `message.GetRole()`, and must guard against `nil` for an empty union before dereferencing the `*string`.